**Did Claude Tag call this connected service?**

Answering that question takes more than one record, because a request can go through without appearing in the export on the Network events tab of the Activity page. Compare the export with the audit log that the connected service itself keeps. Organizations on the Enterprise plan have a third record if they have enabled the Compliance API: Claude's tool calls and the results they returned are included in the session transcript.